**Q: Why does Orderful trust AI-written SQL, and how long did setup take?**

Piers MacDonald, CTO at Orderful, credited three guardrails in Anthropic's November 2026 Claude Tag guide for startups. A semantic layer, which encodes agreed definitions and metrics, constrains the SQL. CI gates the builds. The company also has a process for agreeing on definitions. Without those, he warned, "you get confident-looking wrong answers." On timing, MacDonald said connecting Claude Tag, which lets teammates tag @Claude in Slack, took under 30 minutes. That figure applies to the connection step only, because he counted it from the point when the guardrails were already in place.